**A pairing session: why the MCP audit log was empty (Anthropic Go SDK)**

Two engineers were adding logging to a Go program that uses the Claude API's MCP connector, the beta feature through which Claude calls tools on a remote MCP server.

**Ines:** My loop over `response.Content` prints nothing for the ticket search.

**Tomas:** Which types does your switch match?

**Ines:** Just `anthropic.ToolUseBlock`.

**Tomas:** MCP activity has types of its own. A call shows up as `anthropic.BetaMCPToolUseBlock`, and its outcome shows up as `anthropic.BetaMCPToolResultBlock`. You get to both with `block.AsAny()`.

```go
for _, block := range response.Content {
    switch b := block.AsAny().(type) {
    case anthropic.BetaMCPToolUseBlock:
        log.Println("mcp call", b.ServerName, b.Name, b.Input)
    case anthropic.BetaMCPToolResultBlock:
        log.Println("mcp result", b.IsError, b.JSON.Content.Raw())
    }
}
```

**Ines:** So the call block tells me the server, the tool and the input. How do I spot a failure?

**Tomas:** Check `IsError` on the result block. For the content in raw form, call `b.JSON.Content.Raw()`.

**Ines:** Look at the request too, while you're here. My `anthropic.BetaRequestMCPServerURLDefinitionParam` has `Name: "my-server"`, and yesterday I changed the toolset to `MCPServerName: "tickets"`.

**Tomas:** Change one of them back. The `MCPServerName` in `anthropic.BetaMCPToolsetParam` must be the same string as that `Name`.

**Ines:** Done. Is the beta value right?

**Tomas:** You have `Betas: []anthropic.AnthropicBeta{anthropic.AnthropicBetaMCPClient2025_11_20}` in `anthropic.BetaMessageNewParams`, and you send it with `client.Beta.Messages.New`. That is the constant for the connector.